**Seeing what a connected server offers**

Hannah wrote a small MCP (Model Context Protocol) server for her game studio's asset catalog. She has been rereading her own code to recall which tools it exposes, and she restarts Claude Code whenever the server's SSE connection drops.

The `/mcp` slash command is the place to inspect the server:

```
/mcp
```

Claude Code 1.0.18 (June 9, 2025) added a detailed display of MCP server tools there. The same release added auto-reconnection for MCP SSE connections on disconnect, which addresses her restart habit.

Version 1.0.44 (July 7, 2025) made tool annotations and tool titles appear in the `/mcp` view, so Hannah can check the ones she defined. That release also added support for `resource_link` tool results, which her tools can return to Claude Code from 1.0.44 on.